**I found the domain options on the agent form in the Claude Console, but I can't find the fetch size cap or the search location. Are those API-only?**

They are available in the Console, in a different place. For Claude Managed Agents (beta header `managed-agents-2026-04-01`), the agent form has a **Built-in tools** card, and its `web_search` and `web_fetch` rows are where you set allowed or blocked domains. For the other two settings, open the **Raw** view of the agent's configuration. There you set `max_content_tokens`, which caps the page content that `web_fetch` includes in the context, and `user_location`, which localizes `web_search` results.